Every time Henrik adds a lookup function to his logistics company's Claude assistant, he retypes its name and purpose into the prompt by hand, and the text drifts out of step with his Python code.

The LangChain XML agent in the Claude Cookbook tutorial "Claude RAG agents with LangChain v1" (March 14, 2024, `langchain` 0.1.11) generates that text from the tools themselves. The tools must be turned into a string of `tool_name: tool_description` lines, and a small helper produces it:

```python
def convert_tools(tools):
    return "\n".join([f"{tool.name}: {tool.description}" for tool in tools])
```

The result goes into the prompt's `tools` variable:

```python
prompt.partial(tools=convert_tools(tools))
```

In the tutorial, `prompt` is `hwchase17/xml-agent-convo` pulled from LangChain hub, and `tools` is the list of LangChain tools, `[arxiv_search]`. Henrik puts his own tools in that list, and entries are joined with newlines.